The catalog backend of a public library system is written in Java. One module builds with Gradle, while an older interlibrary-loan module still uses Maven. A developer wants both to delegate small scripting jobs to an autonomous assistant and is unsure which dependency to declare.

Claude Managed Agents (beta) runs that kind of assistant, and Java code talks to it through the Anthropic Java SDK. The same library serves both build tools: group `com.anthropic`, artifact `anthropic-java`, version `3.27.0`.

For the Gradle module, one line is enough:

```kotlin
implementation("com.anthropic:anthropic-java:3.27.0")
```

The Maven module declares the same three values as separate elements:

```xml
<dependency>
    <groupId>com.anthropic</groupId>
    <artifactId>anthropic-java</artifactId>
    <version>3.27.0</version>
</dependency>
```

Once the dependency resolves, either module can go on to create an agent, an environment (the sandbox configuration) and a session.